# The **Provider** selection and span content size

**Provider** is where you can select a partner platform for a Claude API OpenTelemetry destination in the Claude Console. Selecting one affects the content limit, which caps how much prompt and response content each Full content span holds and is 0.75 MB by default. With a partner platform selected, the Console sets a limit that this platform accepts. Partner platforms include Datadog, Honeycomb, Langfuse, and Sentry.